**Q: Several agent sessions started after our last backup, and some are mid-task. What does a restore do to them? We run self-hosted Claude Managed Agents.**

Expect two effects on those sessions' work.

The first concerns workspace files. Sessions created since the backup lose their `/workspace` files unless you copy the files, so include that copy in your restore plan for any session whose files you want to keep.

The second concerns turns that hadn't finished. They run again after the database restore, which means their tool calls can repeat. If an unfinished turn had already called a tool, plan for the possibility that the same call is made a second time. Both effects come on top of the general rule that client writes since the backup started are discarded.